An unfamiliar usage analysis appeared in a hospital supplier's Claude organization, and Tomás, the operations lead, wants to ask its author a follow-up question. Nobody in the team chat remembers starting it.

The Compliance API can answer this. `GET /v1/compliance/activities` returns a `claude_insights_report_triggered` activity when someone starts a Smart Report, which is an aggregate analysis of the organization's usage over a date range. Two optional fields matter here. `requester_account_id` names the member who triggered the report, with an ID like "user_01HX...". `admission_arm` says how that person was admitted: `"admin"` for an organization admin, `"delegate"` for a member allowed to run reports on a limited scope, or `"unspecified"`.

```json
{
  "type": "claude_insights_report_triggered",
  "report_id": "insr_01HX...",
  "requester_account_id": "user_01HX...",
  "admission_arm": "delegate"
}
```

The example shows selected fields only. Neither field is set on events recorded before that field existed, so an older report may lack one or both.